If an application stops compiling after a minor update of the Anthropic Go SDK, check whether it depends on something never documented or intended for outside callers. Being technically public does not shield such code from incompatible changes between minor releases of this Claude API library. The case is a stated exception, covering library internals, to the SemVer (semantic versioning) conventions that the SDK otherwise generally follows.